# Arm by Arm: What Changes and What Stays Fixed

A comparison is trustworthy when few things move between its conditions. The three-arm protocol applies that idea to a Claude API project that already has an eval and is migrating to a model with preserved thinking, such as Claude Fable 5.2, Claude Mythos 5.1 or Claude Haiku 5.5. Those models check that each replayed `thinking` block still matches the system prompt, tools and messages that preceded it. After an edit to earlier content, `drop_block` makes the API discard the later reasoning, whereas `error` fails the request.

| | Arm 1 | Arm 2 | Arm 3 |
|---|---|---|---|
| Inputs | frozen set | same frozen set | same frozen set |
| Harness code | as it is today | as it is today | with the migration fixes |
| `drop_block` | not added | set | set |
| New eval run | no | yes | yes |

**Constant everywhere:** the inputs. The protocol is an A/B/C experiment, and no arm gets its own cases.

**From Arm 1 to Arm 2:** the harness is left alone. `drop_block` is switched on in the eval runner's configuration, and it never goes into production code for this experiment. The runner also saves the `input_transformations` of every response, which is where dropped blocks are reported.

**From Arm 2 to Arm 3:** the fixes are applied and the eval is run again. `drop_block` stays on in both, so the repair is the difference between them.

**The column with no run:** Arm 1 borrows the score the eval already holds. Check the history behind that score first, since it is a clean baseline only when those runs drew no 400 responses from the preserved-thinking check.